Searching text with a regular expression in Claude Managed Agents calls for the `grep` tool. Matching files quickly by a glob pattern is a separate task, and it belongs to the `glob` tool. An agent gets both of them as built-in tools from the prebuilt toolset `agent_toolset_20260401`.